To stand in for a real incident-channel conversation, Anthropic's oncall-kit repository on GitHub includes an invented thread that walks through the usual beats: a bot announces an alert at 08:31, an engineer replies "on it.", she describes what she checked, states a root cause, notes the fix ("auto-recovered; noted."), and marks the incident resolved once metrics return to baseline. No such incident happened; the heading labels it "FICTIONAL — test fixture". That thread is INC-2038, stored as test-fixtures/corpus/threads/INC-2038.md.